**Puzzle: name the SDK from one line of async tools code**

Async tools on the Claude Messages API involve a wait tool declared in `tools` and a `tool_result` block marked as running for a slow call, with the final result sent later. Each fragment below comes from one of Anthropic's SDKs. Identify the language before reading the solutions.

```text
A  {type: "wait_20261101", name: "wait", max_wait_seconds: 600}
B  .add_tool(WaitTool20261101::new().max_wait_seconds(600))
C  Status: anthropic.ToolResultBlockParamStatusRunning
D  .status(ToolResultBlockParam.Status.RUNNING)
```

**A is Ruby**, given that its client is `Anthropic::Client.new(max_retries: 10)`. The wait tool is a plain hash, and a running result uses the string form `status: "running"`.

**B is Rust.** Its client with 10 retries is `anthropic::ClientBuilder::from_env().max_retries(10).build()?`. The matching running result is `call.result("...").status(ToolResultBlockParamStatus::Running)`. Avoid `error_result()` for it, because that method sets `is_error`, which cannot share a block with `status`.

**C is Go**, set on an `anthropic.ToolResultBlockParam`. The client comes from `anthropic.NewClient(option.WithMaxRetries(10))`, and the wait tool with a 600-second maximum is:

```go
{OfWaitTool20261101: &anthropic.WaitTool20261101Param{MaxWaitSeconds: anthropic.Int(600)}}
```

**D is Java**, called on `ToolResultBlockParam.builder()`. The client and the wait tool are built the same way:

```java
AnthropicOkHttpClient.builder().fromEnv().maxRetries(10).build()
ToolUnion.ofWaitTool20261101(WaitTool20261101.builder().maxWaitSeconds(600L).build())
```

The running value is the quickest clue among these four languages: a quoted string in Ruby, `::Running` in Rust, one long constant ending in `StatusRunning` in Go, and uppercase `RUNNING` in Java.